Minutes are now enough for tasks like dashboard creation in Grafana, according to Anthropic's customer case study, and the work is done through natural language conversation. A complete multi-panel dashboard is produced, with visualizations chosen, titles and descriptions written and panels placed. The tool that does this is Grafana Assistant, the Claude-powered multi-agent assistant from Grafana Labs.